**Fact-checking our wiki's line about ZDR**

*Someone wrote in our team wiki that Claude's structured outputs are "fully ZDR eligible, nothing stored, no exceptions." I'm cleaning up the page. Is that sentence accurate?*

It overstates things. Structured outputs, the Claude Platform feature that makes Claude's response follow a JSON schema you send, have qualified eligibility for zero data retention (ZDR). An accurate wiki entry has three parts:

- Your prompts and Claude's outputs are not stored.
- The JSON schema sent with the request is cached for up to 24 hours since its last use.
- Restrictions apply to Covered Models.

"Nothing stored" misses the schema cache, and "no exceptions" misses the Covered Models restrictions. Replace "fully" with "qualified" and list both conditions.